**Q: Can my agent summarize fees and disclosures in friendlier words, as long as it keeps the meaning?**

Anthropic's guide to the anatomy of effective commerce agents (September 2, 2026) designs against that. For fees, disclosures, and other regulated content, the model chooses which product to disclose, and the server supplies every word from approved copy. The same fee fields also sit on the merchant agent's protected list, the fields no change may touch. As a result, neither the consumer agent nor the merchant agent can change or paraphrase them. To confirm the wording reached the user intact, evals check the rendered strings byte for byte.